**Q: I've trained plenty of models, but totalVI is new to me. What settings does the Bio-Research plugin's CITE-seq workflow use to build and train it, and how does it check the run?**

The totalVI reference in the scvi-tools skill of Anthropic's Bio-Research plugin builds the model with `n_latent=20` and `latent_distribution="normal"`. The alternative it mentions is `"ln"`, which it labels log-normal. Training uses `max_epochs=200`, early stopping and a batch size of 128. To check training, it plots `elbo_train` from the model's history. These calls come after `adata` has been registered with `scvi.model.TOTALVI.setup_anndata`:

```python
model = scvi.model.TOTALVI(
    adata,
    n_latent=20,
    latent_distribution="normal"  # or "ln" for log-normal
)

model.train(
    max_epochs=200,
    early_stopping=True,
    batch_size=128
)

model.history['elbo_train'].plot()
```